**Q: My script treats null and `[]` the same for the Claude Science network allowlist in Compliance API data. That's fine, right?**

No, the two mean different things. In a `claude_science_network_allowlist_changed` update (part of the `updates` array of a `ClaudeOrganizationSettingsUpdated` activity), null means that the organization has no list saved, so the built-in allowlist of the standalone Claude Science desktop app applies. A null `current_value` shows that this change reset the list. A null `previous_value` shows that a list had never been saved or had since been reset.

An empty array means that a list is saved and has no domains on it.

```json
{
  "type": "claude_science_network_allowlist_changed",
  "previous_value": [],
  "current_value": null
}
```

This example shows a reset from a saved list with zero domains back to the built-in allowlist.